During hurricane season, the operator of a small marina wants to know which storms are active, whether any are close to her docks, more about a particular one, and what has come through in earlier years. She asks a colleague whether one Claude add-on addresses all of this.

The Vaisala Xweather plugin, listed in the Claude marketplace, has four tools for tropical weather. Two are named for the present: `xweather_get_current_active_tropical_systems` refers to active tropical systems, and `xweather_get_current_tropical_storms_near_location` refers to tropical storms near a location. A third, `xweather_get_tropical_cyclone_detail`, is named for detail on a tropical cyclone. The fourth, `xweather_get_historical_tropical_cyclones`, refers to past cyclones.

The names use three different terms, "systems", "storms" and "cyclone", but all four contain the word `tropical`, which is how she can find them among the plugin's 21 tools.